An engineer at a logistics company is building an internal tool that will run large jobs in bulk, and he wonders whether a flat monthly plan suits that kind of work. The Claude Code ROI guide in the `anthropics/claude-code-monitoring-guide` repository lists a fourth option alongside the Claude Pro and Claude Max subscriptions: API usage.

In the guide's cost comparison, API usage has no fixed monthly price. It is pay-per-token, meaning the charge follows the number of tokens consumed, and the cost varies by model. The guide names custom integrations and batch processing as the work it suits best, which matches both halves of his project. His monthly spend would therefore depend on two things he should estimate in advance: which model the tool calls and how many tokens its jobs consume.